**We're prototyping a web page that calls Claude through our AWS setup, and request signing in the browser looks painful. Any alternative?**

Claude Platform on AWS supports short-term API keys for cases where SigV4 signing isn't practical, with browsers and simple scripts as the typical examples. Mint a key with the token-generator package for your language, then pass it to the client as `api_key`. A simple Python script would do so like this:

```python
from anthropic import AnthropicAWS

client = AnthropicAWS(api_key="...")  # region and workspace ID from the environment
```

Plan on minting fresh keys, since each lasts 12 hours at most, and less if you request a shorter duration or the underlying credential expires sooner.